**Should .terraform.lock.hcl go in .gitignore?**

*That file appeared after my first `terraform init` with the Anthropic provider. It looks machine-generated, so I was about to ignore it. Good idea?*

No, commit it. When you run `terraform init`, Terraform selects the newest release of the Anthropic Terraform provider and records that release in `.terraform.lock.hcl`. With the file in version control, every machine uses the same release.

The recorded release stays in place until you ask for a change:

```bash
terraform init -upgrade
```

Until someone runs that command, each machine that works from the committed lock file stays on the release it records.